A systems administrator at a university lab adds a plugin to the list that sets the run order of mods in Claude Code's managed settings. The plugin doesn't take the position he gave it, and he wants to know what to check.

Two keys control that order: `prependPlugins` runs the listed plugins' mods before every mod a user installs, and `appendPlugins` runs them after. Both are unset by default, and each takes an array of `plugin-name@marketplace-name` strings, so the first check is that every entry has both parts:

```json
{
  "appendPlugins": ["acme-audit@acme-tools"]
}
```

The second check is ownership. In managed settings, Claude Code skips any listed id whose plugin doesn't count as the organization's. A correctly written id is still passed over if the plugin fails that condition.